**Who runs the authorization meetings?**

Hannah, a security practitioner, is preparing an internal briefing on how decisions about access control get discussed in the Model Context Protocol (MCP) community. Her manager asks who actually leads those conversations and which companies they come from.

The body to name is the MCP Authorization Interest Group, the single chartered venue for MCP authorization work. It is led by three facilitators, each serving the initial term:

- Aaron Parecki of Okta (GitHub `@aaronpk`)
- Darin McAdams of Amazon (GitHub `@D-McAdams`)
- Paul Carleton of Anthropic (GitHub `@pcarleton`)

Facilitators open the agenda thread in the `#auth-ig` Discord channel ahead of each call, agree the agenda and hand out time slots, so these are the names Hannah records in her briefing.